**How to prepare for prompt engineering with Claude**

These steps follow the evaluation answers recorded in the Claude Cookbook guide "Retrieval augmented generation" (July 2, 2024, a run with Claude 3 Haiku generating and Claude 3.5 Sonnet judging). According to those answers, prompt engineering should begin only once three things exist: clear success criteria, ways to test empirically against them, and a first draft prompt to improve. A financial analysis task serves as the running example.

1. **Define success in numbers.** Quantitative metrics include F1 score, accuracy, precision, recall and improvement over a baseline. Choose the specific target from industry benchmarks, prior experiments, AI research and expert knowledge. One graded answer in the guide gave an F1 target of 0.85 as an illustration.

2. **Build the test.** A written analysis can be scored by an LLM such as Claude acting as grader. Hand the grader a detailed rubric (a statement of what a good output must contain) along with the output itself, have it evaluate the output against the rubric, and ask for a binary result, "correct" or "incorrect".

3. **Write a first draft prompt.** It only has to be good enough to run through the test, since its scores become the baseline.

4. **Change one thing and measure again.** A role is a sensible first change. The July 2024 answers, written for Claude 3-era models, report that giving Claude a role through the system prompt, such as CFO for financial analysis, yields more detailed, insightful, structured and actionable analysis than assigning no specific role. In the Messages API the system prompt goes in the dedicated `system` parameter.

Compare the graded results of the revised prompt with the baseline from step 3 to see whether the role helped on your task.